# Code review: a shell script that disables a federation rule

The script under review calls the Claude API's beta Remove Federation Rule Workspace endpoint, which disables a workload identity federation rule for a workspace. The submitted version:

```bash
# ANTHROPIC_API_KEY holds an Admin API key
curl https://api.anthropic.com/v1/organizations/federation_rules/$WORKSPACE_ID/workspaces/$FEDERATION_RULE_ID \
    -X DELETE \
    -H "Authorization: Bearer $ANTHROPIC_API_KEY"
```

**Blocking: the path parameters are swapped.** The segment after `federation_rules/` is `federation_rule_id`, the ID of the rule. The segment after `workspaces/` is `workspace_id`, the ID of the workspace to disable the rule for. Both are strings, so the two variables are easy to transpose.

**Blocking: the credential is the wrong kind.** The comment says the variable contains an Admin API key, which this endpoint does not accept. The bearer token must be an OAuth access token with the `org:admin` scope.

**Not blocking: headers.** Leaving out `anthropic-version` is permitted, since that string header is optional. The same holds for `anthropic-beta`, an optional array of AnthropicBeta values. The revision below sets the version explicitly.

**Suggestion: report the error code.** When the call fails, print `error.details.error_code` from the response body. The endpoint can return `sandbox_egress_restricted` there with HTTP status 403, and it can also return the general HTTP errors that apply to any method.

The revised request:

```bash
# ANTHROPIC_API_KEY holds an org:admin OAuth access token
curl https://api.anthropic.com/v1/organizations/federation_rules/$FEDERATION_RULE_ID/workspaces/$WORKSPACE_ID \
    -X DELETE \
    -H 'anthropic-version: 2026-10-21' \
    -H "Authorization: Bearer $ANTHROPIC_API_KEY"
```